`inferenceVertexWorkforceAuthFlow` is an enum key in Claude Desktop on 3P ("Workforce Identity sign-in flow", since version 1.25927.0) that chooses how the identity provider (IdP) sign-in runs. It accepts `browser`, which uses the system browser and is the default, or `broker`, which uses the operating system's Microsoft Entra broker. With `browser`, register the redirect URI `http://127.0.0.1:<port>/callback` at the IdP. For Entra, register `http://127.0.0.1/callback`.